`claude --remote-control`, or `claude --rc`, starts a normal interactive Claude Code session with Remote Control enabled. Remote Control connects claude.ai/code or the Claude mobile app to a session running on your machine, so you can type messages locally while the session is also available remotely. A session name is optional and follows the flag.

```bash
claude --remote-control
claude --remote-control "My Project"
```